Opus Growth, an advertising plugin in the Claude marketplace, offers a comparison across ad accounts. According to its listing, it puts Google Ads, Meta Ads, TikTok Ads, LinkedIn Ads, Microsoft Advertising and ChatGPT Ads side by side. The accounts are shown over the same dates and the same metric.